**Comparison: three engineering reports on setting up a commerce agent with Claude**

Three engineering teams quoted in Anthropic's article "Building commerce agents with Claude" described how quickly they got a commerce agent working. The article introduces Anthropic's commerce blueprint, a repository with working implementations of a shopping agent and a merchant agent plus a Claude Code plugin. All figures below are self-reported by the companies.

| Team | What ran | Time or friction reported | Further observation |
|---|---|---|---|
| Wix | A working commerce agent taking prompts, in a pilot | Within fifteen minutes | The pilot showed the potential of combining Anthropic's AI capabilities with Wix's commerce platform and its expertise in commerce for SMB (small and medium businesses) |
| Zomato | The blueprint | No blockers; "the setup worked exactly as documented" | Built-in practices, from tool iteration limits to prompt caching, were ones it recognized from building Zomato's own agent |
| Another quoted customer | Both commerce agents from the blueprint, running locally | Well under an hour, with live conversations working on the first attempt | Two runs of the Claude Code workflow returned two different architectures, each designed to what the team had asked for |

The reports measure different things. Wix gives the time until one agent accepted prompts, the third customer gives the time until both agents ran locally, and Zomato gives no setup time but reports a smooth setup. Two of them also project savings for newcomers. Zomato predicts that teams standing up their first agent on Claude "will skip weeks of trial and error", and the third customer says that for a team starting from scratch the experience "turns days of agent scaffolding into hours."

The code is available to fork at github.com/anthropics/commerce-agents.